**Computed `agent()` prompts in workflow scripts**

`agent()` prompts that a Claude Code workflow script computes were given a different framing in version 2.1.277 (September 18, 2026). On Bedrock, Vertex and Foundry, such a prompt began reaching the subagent framed as script-authored text. The change was made so the safety classifier does not read the prompt as coming from the user.